**Q: Can I still read a container's logs after it has crashed? I believe the plugin-dev Kubernetes sample skill lists a flag for that.**

It does, and the flag is `--previous`. The Kubernetes Operations skill in the plugin-dev plugin's advanced plugin example (`anthropics/claude-plugins-official`) includes it among its debugging commands, along with commands for running things inside a pod and for checking resource usage:

```bash
kubectl logs <name> --previous  # logs from crashed container
kubectl exec -it <name> -- /bin/sh
kubectl exec <name> -- env
kubectl top nodes
kubectl top pods
```

The two `kubectl exec` lines execute commands in a pod, and the two `kubectl top` lines report resource usage for nodes and for pods.